Claude Sonnet 5, Claude Opus 5 and Claude Mythos 5 had no successful attacks against them on Anthropic's red-teamer-sourced prompt injection evaluation when running with probes, which scan web content, and the safety classifier, which checks actions before they run. Against Claude Fable 5, 0.3% of attacks succeeded. Reporting these Claude in Chrome results on August 26, 2026, Anthropic said it had manually verified that all successful breaks were in low-severity scenarios and that it was working to mitigate them.